**What's `defer_loading` for, and how many tool definitions justify it?**

It pairs with tool search on the Claude API, and it is the lever to reach for when many tool schemas, or a few heavy ones, are driving your cost. The model searches for the tools it needs rather than carrying every schema up front. The threshold is measured in tokens, not in number of tools: under roughly 10K schema tokens, skip it, because the search step is just overhead at that size. So total up the tokens your schemas occupy before changing anything. A handful of compact tools won't benefit, while an agent whose schemas run well past 10K tokens is a candidate for tool search with `defer_loading`.